A developer at a travel-booking company wrote a script that stores a partner's API token for agents to use from shell commands. Against her self-hosted Claude Managed Agents server, the create request comes back with a `400` error.

The script creates an environment variable credential, a secret that the sandbox sees only as a placeholder while the egress gateway proxy inserts the real value. A self-hosted server applies extra rules of its own to these credentials. It rejects any request that breaks one with a `400`, and the error names the field at fault, so the error message tells her where to look.

Two of those rules are worth checking. `networking` must have the type `limited`, with every `allowed_hosts` entry on the server's `egress.allowed_hostnames` list. `injection_location` must be present and equal `{"header": true}` in JSON. The server has other rules besides these two.